**Built-in `gh api` for self-hosted runner sessions without `gh`**

Linux and macOS sessions on a Claude Code self-hosted runner can call `gh api` even when they have no `gh`, starting with release 2.1.326. A built-in version is provided by default and goes via Anthropic, and Anthropic adds their GitHub sign-in, if any exists. Anyone who does not want this default can switch it off with `--use-anthropic-gh false`.